Getting a tool call from a model that refuses to be forced, such as Claude Fable 5.1 or Claude Mythos 5.2, takes three steps in Claude API code. First, say in the prompt which tool is expected: "Use the get_weather tool to answer". Second, inspect the response to see whether a tool call is present. Third, retry when it is missing. The check is needed because the `tool_choice` value used here, `{"type": "auto"}`, leaves the decision to Claude and promises no call.